The research director at a small advisory firm is deciding whether his team can use an AI-written preview of a company's upcoming results. His first question is where the numbers come from.

For the `earnings-preview-single` skill in the partner-built S&P Global plugin, part of Anthropic's `anthropics/financial-services` repository, the answer is two places only. The skill permits the Kensho Grounding MCP, through its `search` tool, and the S&P Global MCP, called `kfinance`. It labels this rule "ZERO EXCEPTIONS" and allows no other tools, data sources or web access of any kind.

The rule also decides what gets printed. Every piece of information in the report must be traceable to either a `kfinance` function call or a Kensho `search` call. If a figure or statement cannot be sourced to one of those two, the skill says it must not appear in the report at all.